**Prove your domain** is a step in the checklist on a Linked billing app's page in the Claude Console. Linked billing is part of Claude Platform OAuth, which is in beta. The step lets you set the app's homepage and obtain the DNS TXT record ahead of publishing. That record proves you control the app's domain, and publishing can ask for it. Because a DNS change can take up to 48 hours to take effect, use the step well before the date the app has to be live.